**Q: My understanding is that a competitive-brief output goes past describing rivals and addresses what we should do about them. Is that accurate?**

Yes. The last part of a brief from the competitive-brief skill, in Anthropic's product-management plugin, is called Strategic Implications, and its job is to tie the analysis back to product strategy. It works through four questions. What should the team build, accelerate or deprioritize given the analysis? Where should it differentiate, and where should it aim for parity with competitors? How should positioning or messaging be adjusted? What should the team monitor going forward? These come after the parts covering competitor overviews, features, positioning, strengths and weaknesses, opportunities and threats.